The Promptfoo evaluation in the Claude Cookbook guide "Classification with Claude" runs from its own directory: enter it with `cd ./evaluation`, follow the setup instructions in `./evaluation/README.md`, and run it. Promptfoo is an open-source toolkit for automated prompt testing. Back in the Python notebook, pandas loads `./data/results.csv` and counts the "PASS" entries in each result column to produce a pass percentage.

```python
import pandas as pd

promptfoo_results = pd.read_csv("./data/results.csv")
result = (
    promptfoo_results.iloc[:, 2:].astype(str).apply(lambda x: x.str.count("PASS")).sum()
    / len(promptfoo_results)
    * 100
).sort_values(ascending=False)
print(result)
```